A developer who wants a Claude Managed Agents session to iterate on its work with grading against a rubric has a dedicated event for the purpose. That rubric-graded iterate loop begins when the client sends `user.define_outcome`. Delivery works the same way as for the other steering events: a POST to `/v1/sessions/{id}/events`, or `client.beta.sessions.events.send` in the Python SDK's beta namespace.